**Logs show nothing after a switch to Claude Opus 5**

Claude Fable 5.1 reasoning was sent to Claude Opus 5, the call succeeded, and your logs contain no diagnosis header. That absence is expected and does not mean the `thinking` blocks were used: the header serves the prefix check (was the history edited?), while this loss comes from the model check (can this model read the block?). Turn on the preserved-thinking beta header, and the Claude API reports every dropped block as `thinking_dropped` with a `path` and the reason `model_binding_mismatch`.